A custom look for Claude Code could come from three places after release 2.1.118 on April 23, 2026. A plugin could supply it through a `themes/` directory. A user could edit JSON files by hand under `~/.claude/themes/`. The third route was to create named custom themes, and move between them, with the `/theme` slash command.